The Organization Admin is one of three roles in setting up Enterprise Frontier Safeguards (EFS, in beta) on Claude Models on Google Cloud (Anthropic managed). Working in the Claude Console, this admin connects the bucket, turns on EFS for each workspace and attaches any key. A cloud admin runs a setup file from the Claude Console that creates the Google Cloud Storage bucket and a key and gives Anthropic access. Your reviewers review Safety Cases afterward.